A monitoring runbook for a hotel chain's concierge bot says, "Read our tier from the Console and look up the monthly cap." The bot uses Claude Models on Google Cloud (Anthropic managed), and the lookup leads nowhere useful.

The Rate limits page in the Claude Console (`platform.claude.com/spending/rate-limits`) normally shows an organization's tier and current limits. On Claude Models on Google Cloud (Anthropic managed) and on Claude Platform on AWS, it displays **Custom tier** for every organization, whatever its actual usage tier.

That label does not remove the cap. The monthly spend caps of Start ($500 USD), Build ($1,000 USD) and Scale ($200,000 USD) also apply on both platforms. Some things differ by platform, such as how spend is counted and how the cap is raised, so the runbook should follow the spend-limit rules for the platform in use.